**Q: Our agent sets up its own vault and adds an `environment_variable` credential from inside its `limited` sandbox. It works fine today. Will that last?**

It won't. In Claude Managed Agents (beta), these calls from a `limited` cloud sandbox are set to fail with 403:

- Creating or updating a vault.
- Creating an `environment_variable` credential or updating its `auth`.
- Creating an `mcp_oauth` or `static_bearer` credential, or updating its `auth`, without a `refresh` block.
- Any other vault credential create or update, even one that changes only `display_name` or `metadata`.

Timing depends on the key. With another organization's key, the 403 rolls out in stages from December 14, 2026. With the session's organization's key, it starts at a later date. Move the vault setup out now. An `mcp_oauth` create or update that includes a `refresh` block already fails with 403.